Not every session of an always-on agent begins at the event inbox. In a custom build, every run (one period of the agent's work) starts with an event from that inbox, a durable list read by a worker. William Hu's guide "Building always-on agents" shows a different route, in which the session, the transcript of messages and tool calls, is started directly and the inbox is skipped. That route belongs to a scheduled deployment in an always-on agent built with Claude Managed Agents.